**Same request, different default**

A Go service that never sets a thinking option can receive reasoning at the front of its responses once it targets a Claude 5 or later model or Claude Mythos Preview, whereas other Claude models would have returned none. Two adjustments follow: look up the answer by each content block's `type` rather than taking the first block, and leave room for thinking in `MaxTokens` (also the C# name; `maxTokens` in Java and PHP, `max_tokens` elsewhere). The cause is the default for an omitted `Thinking` parameter, called `thinking` outside C# and Go.